**Did my export lose the output of Claude's Research feature?**

*I count deliverables per chat by reading `artifacts` from the Compliance API. A chat with a long Research report shows none. Bug?*

The report is most likely there, in a different field. A report from Claude's Research feature can be missing from a message's `artifacts` array, the list of versioned documents that the assistant generated or updated. In that case its text is in the message's `content` instead.

For your exporter, this means a `null` or empty `artifacts` value on an assistant message doesn't show that no report was written. Save the `content` array of every message returned by Get chat messages, the endpoint Claude Enterprise organizations call with a Compliance Access Key, and the report text comes along with it.